**Q: I'm new to this plugin. How do I see where the numbers in a Claude for Manufacturing report came from?**

Look for the figures block. The `shared/computed-figures.md` file in Anthropic's Claude for Manufacturing plugin requires every skill run that reports a number to emit one. It is a table produced by code and placed before the prose that uses it, with one row per figure and four columns: Figure, Value, Computed from, and Filter or query. Two rows from the file's example show the shape:

| Figure | Value | Computed from | Filter or query |
|---|---|---|---|
| Maintenance records, HAAS-VF4-02 | 9 | maintenance export | `asset_id == "HAAS-VF4-02"` |
| PM plan documents found | 0 — **not found by search** | M365 library | search "PM plan"; folder not enumerated |

Each row names the data behind the figure and the filter or query applied.